**voyage-code-2 (Voyage AI embedding model)**

voyage-code-2 is an embedding model from Voyage AI, the company whose embeddings the Claude Cookbook guide on retrieval augmented generation uses for its retrieval system. A reference answer in that guide's evaluation, published July 2, 2024, named voyage-code-2 as the recommended embedding model. It reported that, according to Voyage AI, the model performs 17% better than alternatives. The same reference answer said that voyage-code-2 achieves state-of-the-art results on general-purpose corpora.